**What's the Go call to create the thing that executes custom tools for a Claude Managed Agents session?**

That is the session tool runner, and the Go SDK creates it from the beta session events service:

```go
runner := client.Beta.Sessions.Events.NewToolRunner(runCtx, session.ID, anthropic.SessionToolRunnerOptions{
    Tools: []anthropic.BetaTool{runTests},
})
defer runner.Close()
```

`NewToolRunner` takes three arguments: a context, the session's ID and an `anthropic.SessionToolRunnerOptions` value. In the standard pattern, `runCtx` is a cancellable context shared with your own event loop. The `Tools` field holds the custom tools the runner may execute, here a single one called `runTests` that you build with `toolrunner.NewBetaToolFromJSONSchema`. Defer `runner.Close()` right after creation, then iterate `runner.All()` to drive it.